Meeting creation, resource management and reporting are the three purposes that justify adding the Zoom REST API to an embedded meeting flow. If a project needs none of them, Claude is to leave the REST API out. This rule comes from `/build-zoom-meeting-app`, the slash workflow for building or embedding Zoom meetings in the Zoom plugin for Claude, which is partner-built and hosted in the GitHub repository anthropics/knowledge-work-plugins.